Attaching `AnthropicInferenceAccess` to an application on Claude Platform on AWS also lets it read memory store contents. The same holds for the `AnthropicLimitedAccess` and `AnthropicReadOnlyAccess` managed policies. Each has a `Get*` wildcard that includes one AWS IAM action covering store metadata (`GET /v1/memory_stores/{id}`), all memories (`/memories` and `/memories/{id}` under the store) and version history (`/memory_versions` and `/memory_versions/{id}`). The action is `aws-external-anthropic:GetMemoryStore`.